**Q: Which Illinois deadline types does the template in Anthropic's law school clinic plugin cover?**

The Illinois table in `legal-clinic/references/plausibility-bands/IL.md`, part of the Claude for Law School Clinics plugin, has eleven rows. Each is a `[FILL IN]` placeholder for a typical range that the clinic's supervisor has to complete and confirm. The rows cover:

- the answer to a complaint
- the forcible entry and detainer (eviction) response
- the notice for nonpayment of rent
- the notice for breach of lease
- security-deposit return under the Chicago RLTO
- the small claims answer
- the civil notice of appeal
- statutes of limitations for personal injury, written contracts and oral contracts, one row each
- an Illinois Human Rights Act lawsuit after an IDHR right-to-sue